**Resuming MCP tunnel setup after a certificate trust failure**

One MCP tunnel setup failure in Claude Enterprise sends you to the forward proxy steps rather than to a new setup token. You start by choosing what the forward proxy inspects and follow the forward proxy page from that point. The **Continue the deployment** part has a case for a failed setup, which is the one that applies. This path is for a setup log that reads `certificate signed by unknown authority`.